**Deduplicating thinking blocks in an early turn broke my request**

*Turn three of my conversation had several thinking blocks in a row, so I kept just one. The Claude API complains about the "latest" message, which I left alone.*

```text
messages.{i}.content.{j}: `thinking` or `redacted_thinking` blocks in the latest assistant message cannot be modified. These blocks must remain as they were in the original response.
```

Turn three is the problem. Although the wording says `latest`, this 400 error can come from any assistant turn in which a thinking block was edited, reordered, or dropped from a run of blocks. Keeping one block out of several counts as dropping the others.

Restore that turn and send every assistant turn exactly as it came. Include its `redacted_thinking` blocks along with the `thinking` ones.